**How Claude Code separates settings from instructions in Markdown files**

A Claude Code skill, subagent, output style, or rule keeps both its configuration and its instructions in one Markdown file. Two `---` lines divide them: the YAML between the lines is configuration, and the text following the second line is the instructions. Nothing may come before the first `---`, because it has to be line one. The accepted fields depend on the file type; a subagent has `tools`, for instance, and a skill has `description`. This YAML block is known as frontmatter.